"Self-contained HTML output styled with the EULER design system" is how one Claude marketplace listing describes the format that its plugin produces. A partner-relationship manager who generates a Quarterly Business Review or a partner briefing with this plugin can therefore expect HTML that carries EULER's styling. The listing belongs to EULER for Partner Managers.